**Code review: custom tool server for the operations agent (Claude Agent SDK, TypeScript)**

The pull request adds this tool, registered through the SDK's in-process MCP server:

```typescript
import { tool, createSdkMcpServer } from "@anthropic-ai/claude-agent-sdk";
import { z } from "zod";

const hosts: Record<string, string> = { web1: "healthy" };

const lookupHost = tool(
  "lookup_host",
  "Look up a host's status by name",
  { name: z.string().describe("Host name") },
  async (args) => {
    const status = hosts[args.name];
    if (!status) {
      return {
        content: [{ type: "text", text: `Unknown host: ${args.name}` }],
        isError: true
      };
    }
    return { content: [{ type: "text", text: status }] };
  }
);

const opsServer = createSdkMcpServer({
  name: "ops",
  version: "1.0.0",
  tools: [lookupHost]
});
```

**Comment 1: no extra servers needed.** The description proposes separate servers for the upcoming database tool, API gateway tool and image renderer. Those can join `lookupHost` in the `ops` server, because one server built with `createSdkMcpServer` (`create_sdk_mcp_server` in Python) accepts different kinds of tools side by side.

**Comment 2: differing result styles are fine.** You worried that `lookup_host` reports failures with `isError: true` while the renderer will return `image` or `resource` blocks and the database tool will set `structuredContent`. Error results, image or resource results and structured data can all coexist within one server.

**Comment 3: reconsider the planned GitHub and Slack wrappers.** Building them ourselves is optional. The Agent SDK can connect to external MCP servers, including GitHub, Slack and filesystem servers, so please evaluate that route first.

**Comment 4: decide on approvals.** The SDK's permission configuration sets which tools run automatically and which need approval. Listing `mcp__ops__lookup_host` in `allowedTools` pre-approves the lookup. For the gateway tool, consider adding a `permission_policy` to the config object that `createSdkMcpServer()` returns, which in the TypeScript SDK can require approval for Claude's calls or block them.